**Q: To change my Claude Managed Agents agent's tools, I figured I throw the old agent away and build a replacement, like swapping out request parameters. Correct?**

That isn't the intended lifecycle. An agent is a persistent, versioned resource, not a per-run parameter. You create it once, run many sessions against it, and update it in place when its model, system prompt or tools need to change. Recreating it as a matter of routine defeats the versioning model.

The agent also has to exist before any work can start. A session, the stateful interaction that produces an event stream, references a pre-created agent by ID, so every flow begins with `POST /v1/agents`, and without an agent there is no session.

If the change should apply to a single run only, a session can override `model`, `system` or `tools` for that session alone.